In the address `https://wiki.abcd1234.tunnel.anthropic.com/mcp`, the leading `wiki` is a subdomain that the proxy's `routes` map directs to an MCP server, the trailing `mcp` is the path that server expects, and the middle is the domain assigned to the MCP tunnel (a Claude Platform research preview). When creating a Claude Managed Agents session in the Claude Console, you type the first value into **Subdomain** and the last into **Path** on the server's card, then check the combined result on the **Resolves to** line.